A horror-themed escape-room company scripts its storylines with Claude and has a second model take over when the first one refuses. One storyline shows more billed output than the final script contains, which puzzles the developer, who remembers that continued work is not counted as output twice.

That memory is accurate. In Resumable Messages, a beta feature (header `resumption-2026-10-08`) for continuing a paused turn, no output counts toward `output_tokens` two times. The takeover is a different situation. When another model starts the refused text again, the company pays for the output of both models: what the first wrote and what the second wrote.

The developer should therefore budget a takeover of this kind as two models' output, and include both when adding up `usage` against the limit for the turn.